**`model`, `final_model`, and `model_swapped` for Claude Code subagents**

Three attributes on the Claude Code OpenTelemetry event `claude_code.subagent_completed` cover which models a subagent used. `model` is the model the subagent was resolved to run. `final_model` is the model that produced its final response, and it differs from `model` after a mid-run switch such as a fallback. `model_swapped` indicates whether more than one model served the subagent's requests.